When a developer's sole credential comes from `apiKeyHelper`, a gateway receives the same value twice on Claude Code's startup model-list request (v2.1.248 or later): once as a bearer token and once as an API key. With `ANTHROPIC_AUTH_TOKEN` set, that token takes the bearer position, while a resolved key like `ANTHROPIC_API_KEY` goes in the key position. Under company sign-in, the sign-in's token becomes the bearer value and the key header isn't sent. The bearer position is the `Authorization` header and the key position is `x-api-key` in gateway model discovery.